One colleague on a freight-tracking team says request tracing for Claude works on Amazon Bedrock. Another insists that the server-side view of tool runs is unavailable there. Their shipment-status bot runs on Bedrock, and they need the disagreement settled.

Both are right. OpenTelemetry tracing for Claude is listed as stable on the Claude API, Amazon Bedrock, Amazon Bedrock (bedrock-runtime), Claude Platform on AWS, Claude Models on Google Cloud (Anthropic managed), Claude Models on Google Cloud (Google managed), and Microsoft Foundry. The feature has two parts, though: SDK tracing, configured in code, and API tracing, configured in the Claude Console or with the Admin API. API tracing, which captures server tools run by the API, is limited to the Claude API, Claude Platform on AWS, and Claude Models on Google Cloud (Anthropic managed). The stable listing for Bedrock does not extend to API tracing.